**Q: I set `strict: true` on my Claude API tools. I figured that's a separate system from structured outputs, so it must have separate retention rules. Right?**

Not quite. Setting `strict: true` on tools is called strict tool use, and it runs through the same grammar pipeline as structured outputs, the feature that makes Claude's response follow a JSON schema. Because the pipeline is shared, the same zero data retention (ZDR) terms cover both, with an eligibility of "qualified." In practice, your prompts and Claude's outputs are not stored. Only the JSON schema is cached, for up to 24 hours since it was last used. Those terms also include the condition that restrictions apply to Covered Models.